**Permission rules that match redirected output**

A command that redirects its output, such as `python script.py > output.txt`, is matched by the Bash permission rule `Bash(python:*)` because Claude Code's rule matching learned to handle output redirections. In the same version, debug output from `--debug` started going to a file for simple tailing and filtering, and Claude gained the ability to run a user's own slash commands through the SlashCommand tool. That version was Claude Code 1.0.123.